**Q: A teammate told me MCP tunnels count as zero data retention because the servers stay in our own network. True? Also, which beta flag do they use?**

Your teammate is mistaken. MCP tunnels on Claude Platform, the feature that lets Claude Managed Agents or the Messages API call your private Model Context Protocol (MCP) servers, are not eligible for zero data retention (ZDR). They are a research preview on the Claude API, and hosting the MCP servers yourself does not change that eligibility. The beta header value for the feature is:

```
mcp-client-2026-11-21
```